**Q: We've built text-only integrations for years, and I figured Claude's tool use at its 2024 release was text-only too. Correct?**

Not correct. Anthropic's May 30, 2024 release, which made tool use generally available across the Claude 3 model family, stated that "Tools also work with images." In Anthropic's words, "Claude can incorporate image inputs in live applications." Tool use here means Claude's ability to interact with external tools and APIs. Image support was one of three features Anthropic listed for customizing the end-user experience, alongside tool use with streaming and forced tool use, which lets developers specify which tools Claude should use.